Two groups adjust how Claude behaves in a robotics company's Slack: engineers use deployment scripts, and team leads use the claude.ai web interface. A developer plans two separate collectors, one for each group, plus merging logic to produce a single change history.

One collector is enough. Claude Tag records the same Activity Feed events for a change whether it comes through the Claude Tag API or through claude.ai. A model switched by a script and a model switched by a team lead in the browser each produce `ccr_agent_updated`, so a single Activity Feed query finds both.

A few changes are exceptions to this match, and replacing a secret is one of them, so the collector should not assume identical events there. The feed records changes only while the organization's Compliance API is on. The Claude Tag API is in beta and limited to Claude Enterprise organizations.